**Plugin MCP servers in Claude Code cloud sessions**

Plugin-provided MCP servers, the Model Context Protocol servers that Claude Code plugins bundle, start on demand in cloud sessions. If an MCP call targets a plugin server that has not connected yet, the call starts that server and waits until the connection is made. A typical moment for this is right after an idle cloud session wakes up.